The end-to-end 4D workflow exercise in Claude Academy's AI Fluency for K-12 Educators course, which applies Delegation, Description, Discernment, and Diligence to a real task, includes two questions about the final AI-assisted output. The first asks whether the educator would put their name on it. The second asks whether they need to be transparent with anyone about how it was produced. Both appear in Part II, "Run the full workflow."